**Dating the Sonnet upgrades on the Anthropic API**

Fatima teaches a programming bootcamp where students use Claude Code on the Anthropic API. Her handout says to run `/model sonnet` for small, well-scoped exercises. Students installed Claude Code at different times, and their `/status` screens show different Sonnet versions.

The `sonnet` alias is a short name that resolves to whichever Sonnet version the installed release assigns. On the Anthropic API it changed to Sonnet 5 in Claude Code v2.1.197 and to Sonnet 5.5 in v2.1.284. A later release, v2.1.354, changed it to Sonnet 5.6.

A student on a release from v2.1.197 up to but not including v2.1.284 therefore gets Sonnet 5, and one on v2.1.284 gets Sonnet 5.5. To put the class on one model, Fatima can have everyone use the same release, or give a full model name in place of the alias.